In claude.ai, the setting named **API / Terraform read-only mode** enables read-only mode for Claude Tag, and its wording points at the wrong party. The mode restricts manual changes that people make in claude.ai and Slack. It places no limit on Terraform or on scripts that call the Claude Tag API, which is in beta and available only to Claude Enterprise organizations. Each API endpoint responds identically whether an owner has enabled the mode or left it off.